**`--base-url`, `ANTHROPIC_BASE_URL` and `ANTHROPIC_CUSTOM_HEADERS` on Bedrock**

`--base-url` and its environment variable `ANTHROPIC_BASE_URL` are not used when `ant`, the official Claude Platform CLI, is working with Amazon Bedrock. The reason is that `ant` sends AWS credentials only to Bedrock. `ANTHROPIC_CUSTOM_HEADERS` is not applied to Bedrock requests either. A different URL for Bedrock traffic is set with `--bedrock-base-url` (`ANTHROPIC_BEDROCK_BASE_URL`).